A two-person startup building a market-analysis tool has decided it needs several AI workers, and neither founder has arranged such a thing before. Which structure should they try first? Anthropic's article "Building multi-agent systems: When and how to use them" notes that several coordination patterns exist, among them agent swarms, capability-based systems and message bus architectures. It focuses on the orchestrator-subagent pattern, a hierarchical model in which a lead agent spawns and manages specialized subagents for specific subtasks. Anthropic describes it as a straightforward coordination model and a good starting point for teams new to multi-agent systems. For the founders, that means one lead agent at the top that creates a subagent for each subtask and manages it. Anthropic covers all five patterns in a separate piece, "Multi-agent coordination patterns: Five approaches and when to use them."